**Reading the response after inviting a user through the Claude API**

After an invitation is created, the caller can learn when it was made, when it expires and when it was accepted from `invited_at`, `expires_at` and `accepted_at`. All three use RFC 3339 format, for example `"2024-10-30T23:58:27.427722Z"`, and `accepted_at` may be null. The response also carries `id`, `email`, `role`, `status`, `created_by` (the sender), `rbac_group_ids` (an empty array when no groups are recorded) and a `type` fixed at `"invite"`. Together these fields form the `OrganizationInvite` object that `POST /v1/organizations/invites` returns.